A newline in a tab title breaks the Claude API's rules for tab reports in the browser use tool (`browser_toolset_20260801`). Control characters and Unicode line or paragraph separators are barred from `tab_id`, `title`, and `url`, each of which tops out at 4,096 characters, and `tab_id` cannot be empty. One report holds up to 100 tabs and up to 200 state changes. Passing the length and character checks doesn't make page-supplied text safe from prompt injection, because they set only a minimum. The block being validated is `browser_state`.